An engineer at a small battery startup has a new cell design and a pile of questions about patents. Has someone already published something like it? Could selling it run into patents that others hold? Who else is filing in this area? She would rather ask these things inside the AI assistant she already works with.

The Patsnap IP Plugin, made by Patsnap and listed in the Claude plugin marketplace, is built for this. It brings patent search, analytics and IP (intellectual property) intelligence into an AI assistant, for prior art, freedom-to-operate (FTO) research, patent landscapes and more. Those three uses match her three questions. Patsnap's listing also says "Every finding traceable to its source," which matters to her because she wants to check what she is told. She gets the plugin through the "Add to Claude" button on its marketplace page.